Concert seats sell fast, so a box office bot on Claude Opus 5.5 tells Claude the remaining count before each reply and deletes the stale note afterward.

A turn-scoped system message replaces that cleanup. It is a `role: "system"` entry in the Messages API with `clear_at: "next_user_message"`, and it stops rendering once a later user message arrives. It requires `mid-conversation-system-clear-at-2026-08-21` in the `anthropic-beta` header.

```json
{"role": "system", "content": "Seats left for Friday: 42.", "clear_at": "next_user_message"}
```

Such a message is text-only. It cannot carry `tool_addition`, `tool_removal`, `output_config`, or `cache_control`. After it clears, it must remain in `messages` byte-for-byte on later requests, so the bot neither drops it nor rewrites 42 with a fresh number; each new count goes in a newly appended message. On models with preserved thinking, editing a cleared message makes later thinking blocks fail the prefix check, and the request can get a 400 error.